**When only Claude support can remove a card**

A retired librarian is tidying up his accounts. He remembers once paying for Claude Pro on the web with a card that no longer shows under Settings > Billing, and he is also thinking of deleting the single card that is listed there.

Both cases go through the support team. Some cards used in the past for a web-purchased Claude Pro, Max, or Ultra subscription may not appear in the payment method list, yet they can remain stored with Anthropic's payment processor. A missing entry therefore does not prove that the card is gone, and he needs to contact support to have it removed.

He must also contact support to remove his only card. The "Remove" option in the three-dot menu (More actions) cannot remove the default payment method until another card is the default.